The cold-start-interview skill, part of the corporate-legal plugin in Anthropic's claude-for-legal GitHub repository, instructs Claude to end setup with a note headed "Your practice profile learns." The practice profile is the config file that the setup interview writes. According to the note, output from a skill that feels off usually points to a position that needs tuning, and the output will tell the user which position. The note closes with a time comparison: "Ten minutes of setup gets you a working profile. A month of use gets you one that reads like you wrote it yourself."